# Troubleshooting: an image from the Claude Compliance API arrives as a JPEG without metadata

**Symptom.** You call `GET /v1/compliance/apps/chats/files/{claude_file_id}/content`, the Claude Compliance API endpoint that downloads the binary content of a file referenced in chat messages. The image you receive is a JPEG although the original had another format, its dimensions differ from the original's, or embedded metadata such as location or Content Credentials is missing.

**Cause 1: the image predates the cutoff.** An image file created before December 15, 2026 (UTC) usually downloads as a JPEG copy. That copy may be resized, and it carries no such embedded metadata. Compare the creation date in UTC, because a local date near midnight can fall on the other side of the boundary.

**Cause 2: the original is unavailable.** When the original file is not available, the endpoint usually serves the same kind of JPEG copy. This can explain a JPEG result even for an image created after the cutoff.

**What the other case looks like.** An image file created on or after December 15, 2026 (UTC), with its original available, downloads as that original file. It keeps its own format, and any embedded metadata, location and Content Credentials included, comes with it. December 15 itself counts as part of this newer period.

**What not to conclude.** Missing location data or Content Credentials in a JPEG copy says nothing about whether the original had them, since the copy has no such metadata either way. The JPEG outcome for older images is also the usual result and not a guaranteed one, so check the format of the bytes you actually received.